**`max` or `xhigh` for an autonomous refactoring bot on Claude Opus 4.8?**

Pick `xhigh`, which stands for extra high. Among the levels of the effort parameter, which balances intelligence against token spend, it is the best fit for most coding and agentic use cases on Claude Opus 4.8, and a refactoring bot is both.

The `max` level serves a different purpose: it is a candidate to test on tasks that demand a lot of intelligence. Some use cases do perform better with it. It comes with two cautions, though. The additional tokens might yield diminishing returns, and Claude Opus 4.8 at `max` can sometimes overthink. If one class of your refactors is unusually hard, run it at both levels and compare.